To test an agent that posts match results on an amateur football league's site, a developer writes fake tool calls by hand. One fixture asks to jump to pixel 300, 900 with `scroll_to`, and another drags a team name by its element label. Neither matches what the browser use tool (`browser_toolset_20260801`) allows, because its members differ in the `target` shapes they take.

- Element reference only (`"type": "ref"`, a tag such as `ref_2` from `read_page` or `find`): `scroll_to`, `form_input`, `file_upload`.
- Viewport coordinate only (`"type": "coordinate"` with `x` and `y`): `scroll`, `mouse_move`, `left_mouse_down`, `left_mouse_up`, and `left_click_drag`, whose `from` and `target` are both coordinates.
- Either shape: `hover`, `left_click`, `right_click`, `middle_click`, `double_click`, `triple_click`.

The corrected fixtures give `scroll_to` a reference and give the drag two pixel positions.